An `evaluation.type` of `"auto"` on a Claude Managed Agents (beta) tool use event means the `auto` policy, server evaluation of the call, produced the outcome. The object then nests an `evaluated_permission` whose `type` repeats the event's top-level `evaluated_permission`. For `ask` and `deny` outcomes it also includes a `reason_code`, which your client can branch on and keep in audit records but which is not display text for end users.

```json
{
  "evaluated_permission": "deny",
  "evaluation": {
    "type": "auto",
    "evaluated_permission": {"type": "deny", "reason_code": "high_risk"}
  }
}
```